**Q: We haven't picked a hosting provider yet. Which Claude models keep task budgets available no matter where we end up?**

Six models appear on every platform's list for task budgets (beta): Claude Opus 5.5, Claude Opus 5, Claude Opus 4.8, Claude Sonnet 5.6, Claude Sonnet 5.5 and Claude Haiku 5.5. They are listed for the Claude API, Claude Platform on AWS, both Claude Models on Google Cloud offerings, and Microsoft Foundry whether hosted on Anthropic or on Azure.

The set comes from the narrowest platform. Microsoft Foundry hosted on Azure lists exactly these six and nothing else, which makes it the shortest list. A task budget is an advisory token allowance for an agentic loop, set in `output_config.task_budget` on the Messages API with the beta header `task-budgets-2026-03-13`.